**Somebody on my team insists Linked billing is Opus and Sonnet only. Our app uses Haiku and we're eyeing Fable. Are we stuck?**

Your teammate is mistaken. Linked billing, in beta on the Claude API, also supports Fable, Mythos and Haiku models:

- Fable: `claude-fable-5-2`, `claude-fable-5-1` and `claude-fable-5`
- Mythos: `claude-mythos-5-2`, `claude-mythos-5-1`, `claude-mythos-5` and `claude-mythos-preview`
- Haiku: `claude-haiku-5-5` and `claude-haiku-4-5-20251001`

Check that the Haiku ID in your app is one of those two, and note that the Haiku 4.5 entry is the dated ID `claude-haiku-4-5-20251001`. For Fable, you have three supported IDs to choose from. Requests that send `billing_policy` need the beta header `user-profiles-billing-2026-10-01`.